A new label has appeared beside an Amazon S3 bucket in the Claude Console, right after the admin of a ski resort concierge bot removed that bucket from its last workspace. She assumes that the label will clear overnight.

The label is **Draining**, a status under **Storage destinations** for customer-owned storage in Enterprise Frontier Safeguards (EFS, in beta). It means that no workspace uses the bucket now, but one did. Waiting doesn't end it. To finish retiring the bucket, she deletes the storage destination, which ends **Draining**. Until then, the bucket and Anthropic's access to it stay in place.

Claude Platform on AWS differs. There, a storage destination that a workspace has used can't be deleted, so the bucket keeps showing **Draining**. An admin on that platform plans to keep both the bucket and Anthropic's access.